**Claude Science desktop app and the plugins and skills switch**

The Claude Science desktop app is one of the products affected when a Claude Team or Enterprise organization turns plugins and skills off for everyone. After an Owner turns off the switch under Policy in Organization settings, the app stops getting the organization's plugins, and it also stops getting the skills from claude.ai. The same switch affects claude.ai, Cowork, the Code tab of Claude Desktop and the Claude Code command line.